**Where do I cap monthly Claude Tag spending? And do I need one cap per Slack workspace?**

Open `claude.ai/admin-settings/usage/claude-tag` and enter an amount in your organization's billing currency. That amount is the spend limit, the cap on how much of the organization's usage balance Claude Tag can use each month.

One limit is enough, since it applies across every paired workspace. It resets at the start of each month, and you can change it at any time.

Not everyone can reach that page. An admin whose role can't view billing, a trial organization without usage billing enabled, a single-seat Team plan, or an organization with a hybrid desktop deployment is redirected, and organizations billing through a reseller don't have the page.